Priya, a market analyst, used Claude on a quarterly report and wrote one long note explaining how. It fit the report, but pasted into the leadership slides it filled an entire slide. Her note is an AI diligence statement: an open account of AI's role in a piece of work, together with a commitment to take responsibility for the result. Different readers need different amounts of detail, and any AI tool can produce a version for each. Priya can ask for both at once:

```
Can you create two versions of this AI diligence statement? One for the full internal report (2-3 paragraphs with specific details about the review process) and one shorter version for the executive summary slide deck (2-3 sentences that capture the essentials).
```

The paragraphs go in the report, and the short version goes in the deck.